"I use an API key, so can I skip the command-line tool?" Not if you plan to run the CLI examples that come with the quickstart for Claude Managed Agents (beta). A Claude API key replaces the browser sign-in done with `ant auth login`, yet those examples require Anthropic's CLI on your machine. A macOS user with Homebrew, for instance, adds the tool, called `ant`, like this:

```bash
brew install anthropics/tap/ant
```